Before a first run of Anthropic's computer-use-best-practices demo, its Python dependencies have to be installed and a virtual environment has to be active. Importing `computer_use` and `playwright` together checks this, printing `ok` on success:

```bash
python -c "import computer_use, playwright; print('ok')"
```

A failed import halts the walkthrough, with Claude directing the user to the Installation section of `README.md`. The check is the first item in the environment phase of the `first-run` skill in the claude-quickstarts repository.